An integration engineer has records written before a data format gained new fields. He needs to know how a newer reader handles them, and whether changed values count as a new format.

Claude for Manufacturing, a plugin in anthropics/claude-plugins-official, answers this in the versioning rule for its handoff contracts, the shapes passed between skills. Each contract carries a `contract_version` integer. It increments when the shape changes, not when values change. A consumer reading an older version reads the fields it knows and treats the rest as absent, following each field's declared missing behavior. Three behaviors are permitted. Required means the consumer blocks and names the missing field and the skill that should supply it. Degrades means it proceeds and states the limit in words. Optional means absence needs no comment. Guessing and silent defaults aren't allowed.